**Q: I copied an old snippet that reads `response.content[0].text` after calling Claude from Python. The Claude Cookbook recipe for synthetic test data does something longer. Isn't the first block always the text?**

A: No. A Claude API response can start with a thinking block, so `content[0]` is not guaranteed to be the text you want. The recipe "Generate synthetic test data for your prompt template" (published August 16, 2024), which calls `claude-sonnet-5-5` through the `anthropic` Python SDK, selects the first block whose `type` is `"text"`:

```python
import anthropic

CLIENT = anthropic.Anthropic()
response = CLIENT.messages.create(
    max_tokens=8000,
    messages=[{"role": "user", "content": "Hello"}],
    model="claude-sonnet-5-5",
)
message = next(block.text for block in response.content if block.type == "text")
```

Both of the recipe's helpers that call Claude, `get_test_data` and `call_claude_with_template`, read the reply this way.